Claude Opus 4.5 became a deprecated model on November 23, 2026, when Anthropic published a changelog notice announcing the change. Deprecated here means the model has a scheduled retirement ahead of it. The notice was addressed to API accounts and told them to move any apps that call Claude Opus 4.5 to a newer model before the retirement takes effect.